Five settings tell Gradle how to build a first Java program for the Claude API: the plugin (`application`), the repository (`mavenCentral()`), the Java language version (25), the library (`com.anthropic:anthropic-java:3.27.0`, the Anthropic Java SDK) and the main class (`QuickStart`). Each setting has a block of its own, and the quickstart saves all five in `build.gradle.kts`.

```kotlin
plugins { application }

repositories { mavenCentral() }

java {
    toolchain { languageVersion = JavaLanguageVersion.of(25) }
}

dependencies { implementation("com.anthropic:anthropic-java:3.27.0") }

application { mainClass = "QuickStart" }
```